Someone who keeps a legal knowledge base in GC AI and wants to use it from Claude can add a plugin for that purpose. With it, the person can upload documents, run review playbooks, and ask questions whose answers are grounded in their own files, with each action carried out as that user. The plugin is named GC AI, and its Claude marketplace page is claude.com/marketplace/plugins/gc-ai.